Which icon exists for a settings button, and which values may a given style property take? A designer who also writes front-end code keeps hitting questions like these while building a screen with Adobe's React Spectrum library, and paging through documentation by hand slows him down. The React Spectrum (S2) plugin, listed in the Claude marketplace, covers exactly this kind of lookup. It provides tools for browsing the React Spectrum (S2) documentation in three ways. It can list and read documentation pages. It can search for the icons and illustrations that are available. And it can look up the available styling token values. For the settings button, the icon search is the relevant tool; for the style question, the token lookup applies; and for how a component works, the page tools let the documentation be read directly.